**Quoting script paths in a Claude Code hook command**

Double quotes around the script path let a Claude Code hook run when a placeholder such as `${CLAUDE_PLUGIN_ROOT}` resolves to a path with a space. Written in JSON, the entry looks like this:

```text
"command": "python3 \"${CLAUDE_PLUGIN_ROOT}/hooks/check.py\""
```

The case this addresses is an `asyncRewake` hook in shell form where an interpreter like `python3` precedes an unquoted placeholder. Apply the change to whichever hook runs the script named in the notification `<event> hook needs quotes around a path with a space`, where `<event>` is a name such as `Stop`.